Every "not found" response makes a public library's reading recommender upload the patron's whole chat again. After a deployment put a nonexistent model name in its settings, those uploads fired on each turn and fixed nothing.

The recommender uses message threads, the Claude API beta (header `message-threads-2026-08-12`) that holds a conversation on the server. A continue request sends only new messages. A replay, which is a new create request with the full conversation, is the recovery when the API can't continue the thread. The HTTP status alone doesn't identify that case, because a request for a model that doesn't exist also returns 404.

The handler should read `error.details.error_code` and replay only when the value is `thread_not_found`. That response never says which cause applies, so the code can't tell an expired thread from an unstored turn or a changed API key by reading the error.